**Five misconceptions about Claude customer-managed encryption keys on AWS KMS**

Customer-managed encryption keys (CMEK) let an organization protect its Claude data with a key that it holds in AWS KMS. Several beliefs about the setup are wrong.

*"Access-denied entries in CloudTrail mean the key is misconfigured."* They don't. Whenever Claude checks the key, CloudTrail gains four access-denied errors. These are part of normal operation, and a team that finds them noisy can filter them out.

*"The key has to live in `us-east-2`."* Every AWS commercial region is acceptable. `us-east-2` is the choice for the lowest latency. The setup does call for a particular kind of key: symmetric, with usage "Encrypt and decrypt", key material origin KMS, and Single-Region regionality.

*"CMEK needs a brand-new key."* A key that already exists in AWS KMS can serve once its key policy is replaced. One exception needs care: if that key is already protecting Claude data, the replacement policy has to carry one additional statement.

*"The policy cannot be narrowed to workspaces."* It can list workspace compartment IDs, which limits the key to those workspaces.

*"Attaching the key moves everything in the workspace under it."* On Claude Platform, whatever the workspace already holds remains under Anthropic's key. A fresh workspace is therefore the ideal target, and it has to be one that retains data. Claude Enterprise raises a different concern: some features turn off or change under CMEK, and the organization should know which ones before it begins.